A student has chosen a palette for the Claude Desktop app's Code tab and wants it applied whenever a session begins. In a Claude Code mod, that job belongs to the JavaScript file `hooks/register.js`. It imports `makeColors`, which builds a theme from hex colors, and calls `$.theme.set` on the `session.start` event:

```javascript
import { makeColors } from './make-colors.js'

const { theme } = makeColors({
  label: 'Paper',
  light: {
    gray: { anchors: { 'surface-0': '#efe6d3', 'text-primary': '#2a241d', 'text-muted': '#6a5f50' } },
  },
  dark: {
    gray: { anchors: { 'surface-0': '#1f1a15', 'text-primary': '#f0e7d7', 'text-muted': '#aca08d' } },
  },
})

export function register(on) {
  on('session.start', async ($, e, next) => {
    await $.theme.set({ colors: theme })
    return next(e)
  })
}
```

Claude Code v2.1.324 or later is required in the Code tab. The colors disappear if any mod later calls `$.theme.set` or `$.theme.clear()`, so the student uses one theme-setting mod at a time.